**Q: How are the candidate causes ordered in root-cause-capa, and is evidence attached only to the chain as a whole?**

Evidence is attached at a finer level than that. In the root-cause-capa skill of the Claude for Manufacturing plugin, a candidate cause is built as a causal chain, and each link of the chain carries its own evidence for and against. The chains are then ranked by evidential strength. Every chain also names the test that would confirm it or kill it. The skill's quick start states the two steps this way:

```
→ Build candidate chains, each link carrying its own evidence for and against
→ Rank by evidential strength; name what would confirm and what would kill each
```